Members of a coffee chain's loyalty program keep asking the support chat how many points they have. The developer exports balances each night into the same vector index that holds the FAQ, and by lunchtime the numbers are stale.

Embedding-based Retrieval Augmented Generation (RAG), which looks up stored information by vector representation, is not sufficient for queries that need real-time information, such as account balances or policy details. Tool use on the Claude API is the approach that gives accurate, real-time responses. The developer defines a tool and passes it with the Anthropic Python SDK:

```python
from anthropic import Anthropic

TOOLS = [
    {
        "name": "get_points_balance",
        "description": "Return the member's current points balance.",
        "input_schema": {
            "type": "object",
            "properties": {
                "member_id": {"type": "string", "description": "The member ID."}
            },
            "required": ["member_id"],
        },
    }
]

response = Anthropic().messages.create(
    model="claude-opus-5-6",
    max_tokens=2048,
    messages=[{"role": "user", "content": "How many points does member M204 have?"}],
    tools=TOOLS,
)
```

The definition performs no lookup itself. A `tool_use` block signals the application to fetch the balance and send it back as a `tool_result`.